**Given a bundle ID, how do I read and edit that ClaudeTag bundle in Go?**

Use `Get` and `Update` on the beta service `client.Beta.Organization.ClaudeTag.Bundles` in the Anthropic Go SDK. Each takes a context, the string `bundleID` and its own params type.

```go
var query anthropic.BetaOrganizationClaudeTagBundleGetParams
bundle, err := client.Beta.Organization.ClaudeTag.Bundles.Get(ctx, bundleID, query)

var params anthropic.BetaOrganizationClaudeTagBundleUpdateParams
// fill in params here
updated, err := client.Beta.Organization.ClaudeTag.Bundles.Update(ctx, bundleID, params)
```

The path is /v1/organizations/claude_tag/bundles/{bundle_id} in both cases, and the HTTP method is what differs: GET for `Get` and POST for `Update`. Both calls return `*anthropic.BetaClaudeTagBundle` and an `error`, so code that handles a fetched bundle also handles an updated one.